**Board summary of an investigation in employment-legal: what goes in?**

Four parts, according to the internal-investigation skill in Anthropic's claude-for-legal employment-legal plugin. The Leadership/Board summary, which supports a governance decision, opens with the allegation and scope in one paragraph. It then gives the key findings, the business impact or exposure, and what the company is doing about the matter. The exposure part stays high level and includes no specific legal analysis.

At the top sits the plugin's work-product header, a label taken from the `## Outputs` part of the plugin's CLAUDE.md configuration file. Its wording differs by the user's role, which is recorded under `## Who's using this` in that same file.